**Is `ant apply` only for agents and environments?**

*I had the impression that the `ant` CLI's file sync covers those two, and that everything else in Managed Agents has to be created by hand.*

It covers more. `ant apply` (in `ant` 2.18.0 or later) is the recommended flow for six kinds of Managed Agents resources: agents, environments, skills, memory stores, vaults and deployments. Each resource is one file in your repo, except a skill, which is one directory. The usual folders look like this:

```
agents/summarizer.md
environments/cloud.yaml
skills/pr-summary/SKILL.md
memory_stores/notes.yaml
vaults/team.yaml
deployments/nightly.md
```

The vault file describes only the container and never holds a credential.